**Q: How does our bootstrap server know which user is asking? I'd like Claude Desktop on 3P to use our company's single sign-on for that.**

Configure `bootstrapOidc` ("Bootstrap OIDC parameters"), an object key available since version 1.10628.0. It names your organization's OpenID Connect identity provider. The user signs in through a browser, and Claude Desktop on 3P sends the resulting token as Bearer to the bootstrap server, which is the endpoint that returns the per-user config overlay.

If you leave `bootstrapOidc` unset, the bootstrap sign-in takes a different form: it uses a device code on the bootstrap server's own origin.

You set `bootstrapOidc` in an MDM profile or the local configuration file. It is not available in the Admin Console and is ignored in a bootstrap server's response.